`--log-level <level>` sets the log level of the Claude Code self-hosted runner. It accepts two values: `info`, which is the default, and `debug`. Unlike most runner flags, it has no corresponding environment variable. The runner is the process that executes Claude Code cloud sessions on your own hosts in a self-hosted environment, a feature in public beta on Team and Enterprise plans.

```bash
claude self-hosted-runner --environment-secret-file /etc/runner/secret \
  --log-level debug
```